While writing a strict response parser for a lab's data-cleaning service, Ingrid hits an entry she did not plan for. It has no text and no tool input, only an identifier, and it relates to a spreadsheet of sensor readings that was uploaded for Claude to work on. Her parser rejects it as malformed.

The entry is valid. Among the content blocks that the Claude API's beta Create a Message endpoint (`POST /v1/messages`) can return is `container_upload`, the response model for a file uploaded to the container. Its shape is small: `type` is `"container_upload"`, and `file_id` is a string that identifies the file.

```json
{
  "type": "container_upload",
  "file_id": "<file id>"
}
```

Ingrid adds `container_upload` to her list of accepted block types and stores the `file_id` with the job record, which lets her see which uploaded file a run involved.